Storage and key requirements in **Policy for new workspaces** come in a general and a specific form. The policy, part of Enterprise Frontier Safeguards (EFS, beta on Claude Platform), can require customer-owned storage or a customer-managed key, or it can name the exact bucket or key to use. Add the bucket or register the key before requiring it. If you skip that, no one can create a workspace that keeps Sealed Safety Data, the prompts, responses and model reasoning that are encrypted in Anthropic's format.